A cleanup script that deletes Claude API OpenTelemetry destinations and then reads `id` from the reply is using the beta's field name. That name is returned only while the request includes this header:

```
anthropic-beta: telemetry-destinations-2026-08-11
```

When the header is gone, whether it was removed by hand or left out by an upgraded Anthropic SDK or CLI, the script has to read `telemetry_destination_id` from the delete response.